**How to get the Agent Battle bot server running**

Agent Battle is the "Claude Plays Minecraft" workshop in Anthropic's `anthropics/cwc-workshops` repository, a demo that is not maintained. Its bot server lives in the `bot/` directory, and five commands take it from a fresh clone to a bot that acts.

```bash
# 1. install java 21 (host) and node deps
sudo apt-get install -y openjdk-21-jre-headless && cd bot && npm install

# 2. start the Minecraft server
./server.sh &

# 3. start the bot
node bot.js &

# 4. peek at state
curl -s localhost:8088/state | jq .

# 5. tell the bot to do something
curl -s -XPOST localhost:8088/action \
  -H 'content-type: application/json' \
  -d '{"name":"chat","args":{"text":"hello world"}}'
```

Step 1 puts Java 21 on the host and installs the Node dependencies.

Step 2 runs `server.sh`, which fetches and launches the Minecraft server in offline mode. The first run downloads a jar of about 50 MB and creates the `server/` directory, which holds the jar, the world and `eula.txt`. The script pins Minecraft to version 1.20.4, because that is what mineflayer 4.20.x, the package the bot is built on, supports cleanly. Moving to another Minecraft version usually means upgrading mineflayer as well.

Step 3 starts `bot.js`. The bot joins the game under the username "claude", and the same program serves an Express HTTP API on port 8088 and a viewer on port 3007, reachable at http://localhost:3007.

Steps 4 and 5 use that API. The first reads the bot's state as JSON and formats it with `jq`. The second posts a `chat` action whose text is "hello world".